Checking how a PowerPoint slide actually renders calls for a picture of it, and these two commands produce one by going from `presentation.pptx` to a PDF and then to a JPEG:

```bash
soffice --headless --convert-to pdf presentation.pptx
pdftoppm -jpeg -r 150 -f 1 -l 1 presentation.pdf slide
```

Running them is a required step for each slide in fsi-strip-profile, the company profile skill from the investment-banking plugin in Anthropic's anthropics/financial-services repository, where the image feeds a mandatory visual review.